**Translation guide: from a C# or PHP agent to Rust**

Teams that move a Claude Messages API agent to the Rust SDK can carry async tools across with little renaming. Async tools let the application report a slow call as running, keep the conversation going, and send the final `tool_result` afterwards.

**The wait tool.** This entry in `tools` is what Claude calls to pause for a result. All three SDKs name its type `WaitTool20261101` and differ in how the 600-second limit is set:

- C#: `new WaitTool20261101 { MaxWaitSeconds = 600 }`, held in a `List<ToolUnion>`.
- PHP: `WaitTool20261101::with(maxWaitSeconds: 600)`, from `Anthropic\Messages\WaitTool20261101`.
- Rust: `.add_tool(WaitTool20261101::new().max_wait_seconds(600))`.

**The client.** Keep the 10 retries, which help the loop outlast a short API overload. C# sets them at construction with `AnthropicClient client = new() { MaxRetries = 10 };` and PHP with `new Client(requestOptions: ['maxRetries' => 10])`. TypeScript's `new Anthropic({ maxRetries: 10 })` and Ruby's `Anthropic::Client.new(max_retries: 10)` follow that constructor style too. Rust uses a builder: `anthropic::ClientBuilder::from_env().max_retries(10).build()?`.

**The running result.** Rust derives it from the call:

```rust
call.result("Started the build. It is still running.")
    .status(ToolResultBlockParamStatus::Running)
```

**The trap.** Rust also offers `error_result()`. It sets `is_error`, and the Messages API doesn't allow `is_error` and `status` together on one `tool_result` block, so adding a status to its output gives a block that breaks the rule. Begin from `result` whenever the block needs a status. In any SDK, a helper that adds `is_error` automatically should be bypassed, with the `tool_result` block built directly in your code.